A non-lawyer who has not shown proposed redlines to an attorney needs something to bring to one, and possibly a way to find one. The first need is met by a one-page summary listing counterparty, agreement type, the redlines, the playbook position behind each, fallbacks and questions for the attorney. The second is met by directing the user to a professional regulator for referrals, such as a US state bar, the SRA or Bar Standards Board in England & Wales, or a Law Society in Scotland, Northern Ireland, Ireland, Canada or Australia. Anthropic's claude-for-legal repository specifies both in its vendor-agreement-review skill.